Aisha's analytics team runs Claude Code on Google Cloud's Agent Platform (formerly Vertex AI) with `CLOUD_ML_REGION=global`. She learns that one model she wants is offered only in specific regions, and she'd rather not move every model off the global endpoint.

Per-model `VERTEX_REGION_CLAUDE_*` variables solve this. With `CLOUD_ML_REGION=global`, they override the region for models that don't support global endpoints. These two lines illustrate the naming, for Claude Haiku 4.5 and Claude Sonnet 4.6:

```bash
export VERTEX_REGION_CLAUDE_HAIKU_4_5=us-east5
export VERTEX_REGION_CLAUDE_4_6_SONNET=europe-west1
```

Most model versions have such a variable, listed in Claude Code's environment variables reference. To see which models support global endpoints and which are regional only, Aisha checks the Agent Platform Model Garden at https://console.cloud.google.com/vertex-ai/model-garden.